Questions about an ownership structure, a fund, an agreement or a tax classification held in Ontra can be asked from inside an AI tool such as Claude. Legal entities, people and jurisdictions are also among the topics a user can ask about, and the marketplace description says there are further ones it does not name. The connection that handles these questions is the Ontra MCP Server, available through the Ontra plugin in the Claude marketplace.